**Q: My script schedules lots of Zoom meetings under one host. I figured the 100-a-day cap was per meeting ID, so new meetings wouldn't add up. Is that how it works?**

No, the cap follows the user. According to the rate-limits reference in the Zoom Plugin, a partner-built Claude plugin in Anthropic's knowledge-work-plugins repository, Zoom limits meeting and webinar create and update operations to 100 per day per user. The reference notes that the 100/day limit applies to all Meeting/Webinar IDs hosted by a specific user, so spreading the work over many meetings with the same host does not raise the allowance. Updates fall under the limit as well as creations, and webinars as well as meetings. The limit resets at 00:00 UTC.